**Q: We have one channel with guests in it and another that's shared with a different company. Will Claude Tag respond in those, and could it go digging through the rest of our workspace for an answer?**

Whether Claude answers there is up to your admin. In Claude Tag, answering in a channel with guests, or in a channel shared with another company, is an admin setting, so ask your admin how it is set for your workspace. As for your second question, no: where Claude does answer in a guest or shared channel, it keeps to that channel and does not search the rest of the workspace from there.